# Settings review: missing `"$defaults"` after `/auto-mode-setup`

A developer ran Claude Code's `/auto-mode-setup`, which drafts settings for the auto mode classifier, and shared part of the resulting `~/.claude/settings.json`:

```json
{
  "autoMode": {
    "environment": [
      "Source control: github.example.com/acme-corp and all repos under it"
    ],
    "allow": [
      "Writing to s3://acme-scratch/ is allowed: ephemeral bucket with a 7-day lifecycle policy"
    ]
  }
}
```

**Comment on `environment`.** The literal string `"$defaults"` is absent, so the default entries are gone. The developer picked "replace" when the command asked whether to add to or replace the existing environment list. Replacing removes `"$defaults"`; adding would have kept it.

**Comment on `allow`.** This list lacks it too. When saving a draft, Claude Code puts `"$defaults"` into each `allow`, `soft_deny`, and `hard_deny` list that the draft adds entries to. The exception is an `allow` list you already wrote without it, which is the case here: the developer's hand-written rule was preserved, and so was the omission.

**No change needed elsewhere.** `soft_deny` and `hard_deny` are unset. Sections are evaluated independently, so their default lists remain intact.

**Suggested fix.** The draft could only be accepted or discarded as a whole, so single-entry corrections are made by editing the file afterwards. Every list you set should include `"$defaults"`, or you lose the built-in rules it holds:

```json
{
  "autoMode": {
    "environment": [
      "$defaults",
      "Source control: github.example.com/acme-corp and all repos under it"
    ],
    "allow": [
      "$defaults",
      "Writing to s3://acme-scratch/ is allowed: ephemeral bucket with a 7-day lifecycle policy"
    ]
  }
}
```

Run `claude auto-mode config` after saving to confirm the rules.